salesforce-ask, the skill in the Sales Analytics Agent plugin on the Claude marketplace, guides Salesforce pipeline reviews and only reads. Its description also covers requests to change records, with the instruction "Load for record change requests to check limits." The stated reason for loading the skill on such a request is to check limits.